`"inactive"`, `"active"` and `"archived"` are `status` values that the Claude Admin API reports for an API key. A key that has been disabled shows `"inactive"`, and it shows `"active"` after it has been re-enabled. Deleting a key doesn't remove it from the List API Keys endpoint: the key continues to appear there with `status: "archived"`.